`CLAUDE_CODE_SKIP_VERTEX_AUTH` changes how you respond to Claude Code's `Google Cloud credentials expired or invalid` error, which reports a 401 on a request to Google Cloud's Agent Platform. If the variable is set and you route requests through an LLM gateway, the credential to renew is the gateway token. Refresh it in `ANTHROPIC_AUTH_TOKEN` or `ANTHROPIC_CUSTOM_HEADERS`, whichever carries it, then retry. When the hint says credentials are managed by this environment, retry or contact your administrator instead.